In her first week at a software consultancy, Mei hears colleagues talk about one AI agent handing work to smaller ones. She asks what these smaller agents are and whether they are considered good design.

They are called subagents: agents with their own context window, tools, and instructions, orchestrated by a coordinator. Anthropic's October 22, 2026 article "Building agents: When to fold subagents into your main agent loop" describes them as a core component of agent design, even though it argues that many enterprise deployments benefit from having fewer. It names three things subagents are effective at: verification, parallel work, and modular permissioning. Anthropic says it uses subagents in many of its own agents built on Claude Platform, and it gives its multi-agent research system as an example.